**`gates.py` in the `shopping_agent` package**

`gates.py` is a module of the shopping agent core in Anthropic's anthropics/commerce-agents repository. It holds four things: cart provenance, the options hold, quantity caps and the per-session write lock. The options hold concerns product families, which are records with `options` and `variants`. Under it, a family is added to the cart as one of its variants. The module is part of the code shared by the agent's three runtime paths.